Objectives and Endpoints are two fields in the Synopsis of the NIH/FDA clinical trial protocol template bundled with Anthropic's clinical-trial-protocol skill. Each lists primary and secondary items, and these should be the same as the ones in the body of the protocol. According to the template, objectives align with Primary Purpose in clinicaltrials.gov, while endpoints align with Outcome Measures in clinicaltrials.gov.